**I heard Anthropic interviewed the people behind Devin. Who was in that conversation, and what did they talk about?**

That was a customer Q&A titled "Building an autonomous AI engineer: A Q&A with Cognition," published by Anthropic. Two people from Cognition, the company that makes the AI software engineer Devin, took part: CEO Scott Wu and Walden Yan, who is co-founder and CPO. The conversation covered three themes. They discussed what makes autonomous agents fundamentally different from code-completion tools, how the capabilities of Claude models have shaped Devin's evolution, and what lies ahead for software engineering.